# Glossary of OpenTelemetry Terms for Claude API Tracing in Python

Each entry defines a term that appears when Python code traces Claude API calls with OpenTelemetry, with or without the Anthropic Python SDK.

**Console exporter.** `ConsoleSpanExporter` sends spans to the console. To print every Anthropic SDK span, call `provider.add_span_processor(SimpleSpanProcessor(ConsoleSpanExporter()))` on the tracer provider, and register that provider before the first call you want traced.

**Content mode.** This setting lives under the `traces` key of the client's `open_telemetry` dict. The value `"content"` asks the SDK to record content in its spans:

```python
client = Anthropic(
    open_telemetry={"tracer_provider": provider, "traces": {"content_mode": "content"}}
)
```

That same constructor call also points the client at a specific tracer provider.

**`open_telemetry` option.** An argument to the `Anthropic` constructor that governs tracing client by client. It accepts `False`, which stops spans from that client, or a dict. The dict's keys include `tracer_provider` (which provider to use), `traces` (which holds `content_mode`) and `conversation_id`.

**Parent span.** A span of your own that encloses an SDK call. Obtain a tracer with `tracer = trace.get_tracer("my-service")`, then make the call inside `with tracer.start_as_current_span("summarize_issues"):`. Three levels result: your span holds the SDK span, and the SDK span holds the API span.

**Propagator.** `TraceContextTextMapPropagator`, found in `opentelemetry.trace.propagation.tracecontext`, carries trace context to the Claude API when the Anthropic SDK is not making the request. Its use is a single line, where `headers` is the dict of request headers:

```python
TraceContextTextMapPropagator().inject(headers)
```

**Span.** The record of one operation within a trace.

**`traceparent`.** The request header that the propagator writes for whichever span is active when `inject` runs.